**`switchModelsOnFlag` in Claude Code**

`switchModelsOnFlag` is the setting that skips Claude Code's question about switching models after a message is flagged. The question was introduced in version 2.1.359 (January 5, 2027) for third-party providers and for setups with telemetry off. In those setups Claude Code began asking once whether to switch models when a message is flagged.